Priya wrote the script that fetches source code for her company's coding sessions, and it exits with an error whenever it isn't told which ref to check out. It worked for weeks, then failed for a colleague who returned to a conversation in which he had added a second repository.

Her script is the `checkout` lifecycle hook of a Claude Code self-hosted environment, a public beta for Team and Enterprise plans that runs cloud sessions on runners inside the organization's network. A repository added mid-session is first cloned by Claude with `git clone`. When the session resumes, however, the `checkout` hook runs for that added repository too, and `CLAUDE_RUNNER_REPO_REF` is empty for it. Priya needs to change the hook so that an empty `CLAUDE_RUNNER_REPO_REF` is a case it handles and no longer an error.